**A conversation about a prototype: why begin with Claude Haiku 5.5?**

Two engineers are planning a live autocomplete feature for a notes app, built on the Claude API.

**Junior:** I assumed we'd grab the most capable Claude model and scale down later.

**Senior:** That path exists for complex work. Ours is a prototype, it has a tight latency requirement, the budget is small, and it will handle a high volume of straightforward requests. Those four situations are exactly where the efficiency-first approach is best.

**Junior:** Meaning what, in practice?

**Senior:** We implement with a faster, more cost-effective model such as Claude Haiku 5.5. We test the use case thoroughly and see whether performance meets our requirements. We upgrade only if a specific capability gap makes it necessary. We iterate quickly, development costs stay lower, and for many common applications it's often enough.

**Junior:** Is Claude Haiku 5.5 meant for this?

**Senior:** It's the suggested start when you need the lowest latency and price. Real-time applications are one example. Others are high-volume intelligent processing, subagent tasks, and cost-sensitive deployments that need strong reasoning.

**Junior:** How will we know there's a gap?

**Senior:** We write benchmark tests specific to autocomplete. A good evaluation set matters more than any other step. We run our actual prompts and data, compare models on accuracy, response quality, and edge cases, and then weigh performance against cost.

**Junior:** And if the scores are low, we switch models?

**Senior:** First we check whether the model we're on supports effort, which several Claude models do. That parameter trades intelligence for speed and cost, and tuning it often works better than switching. We'd start at the model's recommended effort level and adjust from what the evals show.